**Answering a slow tool call before it finishes**

Claude has called your custom test runner, and the tests will take minutes. With async tools in the Claude API, you can reply now and deliver the output afterward, provided that the model supports the feature and the call targets a custom tool. The message with your reply must also answer any other calls from that response. The reply itself has to be the call's first result and carry a `status` of `"running"`, which makes it a running result:

```json
{
  "type": "tool_result",
  "tool_use_id": "toolu_01",
  "content": "Started job 12. The tests are still running.",
  "status": "running"
}
```